**I saved the policy, so are my older workspaces on EFS now?**

*We set **Policy for new workspaces** in the Claude Console this morning. I assumed it would move all our current workspaces over to Enterprise Frontier Safeguards too.*

It doesn't. **Policy for new workspaces** applies to new workspaces, and saving it leaves the ones you already have unchanged.

To change an existing workspace, turn on Enterprise Frontier Safeguards (EFS, in beta on Claude Platform) for that workspace. On the Data retention page, switch from **Organization** to the workspace at the top. Select the **Enterprise Frontier Safeguards** card first, then your storage, then your own key if you want one, and save. The Default Workspace is an exception, because it can't use EFS at all.